**Activation phase: discussion, retrospectives and surveys**

Activation, Phase 2 of a Claude for nonprofits rollout, comes with three tips for collecting feedback from first users. Admins launch Slack or Teams channels for ongoing discussion. They host 30-day retrospectives, which are look-back meetings that capture lessons learned. They also send baseline surveys in order to track progress and use cases.